**Q: We're on the Team plan. I assume our admin has to flip a switch before Claude can use my own calendar or email from a Slack channel?**

No switch is needed. For every organization on the Team plan, personal connectors in Slack channels are already on, and an admin has nothing to set up. Personal connectors are the tools you add to your own claude.ai account, such as a calendar or email. If a task you ask Claude Tag for in a channel needs one of them, Claude can offer to use it and asks for your approval first. Admins on Team and Enterprise plans do have a related control: they manage what Claude holds for review. That control is not a setup step for a Team organization.